At the low-cost end of the newest models Anthropic measured, Claude Haiku 5.5 fits Claude Platform work that is high in volume, sensitive to latency, and produces outputs you can check. Anthropic tested it at `medium` effort on a Claude Managed Agents task set of 79 tasks. It passed 93% of attempts, at about $0.011 USD per passed attempt. That pass rate comes from a single run.